**Decision guide: which `TryPick` method fits a message batch result in C#?**

Once a batch on the Message Batches API has ended, the Anthropic C# SDK delivers its results through `await foreach (var item in client.Messages.Batches.ResultsStreaming(batch.ID))`. Each `item` has `CustomID`, the label given to the request, and `Result`, the outcome. `Result` has one method for each of four outcomes.

| Outcome to test for | Method on `item.Result` |
|---|---|
| The request succeeded | `TryPickSucceeded` |
| The request failed with an error | `TryPickErrored` |
| The request was canceled | `TryPickCanceled` |
| The request expired | `TryPickExpired` |

**If you want Claude's reply,** call `TryPickSucceeded(out var ok)`. A return value of true means that `ok.Message` holds the message. To reach the text, take the `Value` of each block in `ok.Message.Content`, keep those of type `TextBlock`, and read `Text`.

**If you want the kind of failure,** call `TryPickErrored(out var failed)`. On true, the error type is `failed.Error.Error.Type.Raw()`. The name `Error` appears twice in that path, and the repetition is correct.

```csharp
await foreach (var item in client.Messages.Batches.ResultsStreaming(batch.ID))
{
    if (item.Result.TryPickErrored(out var failed))
    {
        Console.WriteLine($"FAILED {item.CustomID}: {failed.Error.Error.Type.Raw()}");
    }
    else if (item.Result.TryPickSucceeded(out var ok))
    {
        foreach (var text in ok.Message.Content.Select(b => b.Value).OfType<TextBlock>())
        {
            Console.WriteLine($"OK {item.CustomID}: {text.Text}");
        }
    }
}
```

**If both calls return false,** this loop prints nothing for the item. The two outcomes left are the ones that `TryPickCanceled` and `TryPickExpired` identify, and a program that reports on every request checks those methods as well.